Dana wants her engineers to reach Datadog from Claude without separate logins, and her company has no identity provider. Claude-issued auth, a beta part of Enterprise-managed auth on Team and Enterprise plans, handles this. It is set up once per connector:

1. In Organization settings > Connectors, select the connector.
2. On the Configuration tab, click "Set up" next to Managed authorization.
3. On the Connect step, select "Claude-issued" under Identity source and copy the issuer URL.
4. In the service's admin console, add the URL as a trusted issuer for the workspace, following the provider's guide linked from the Connect step. A non-admin shares both with an admin.
5. Paste any workspace or tenant ID from the service into Claude's tenant field.
6. Click "Test connection," then "Enable and continue."
7. Choose who gets the connector. All roles get it by default.